The team behind a language-tutoring app built on Claude is drawing an access map of its S3 bucket. One developer assumes that a single identity both puts safety data in and takes it out, and draws one two-way arrow.

That map needs two arrows. In customer-owned storage for Enterprise Frontier Safeguards (beta), where Sealed Safety Data lives in your own Amazon S3 bucket, writing and reading go through separate IAM roles.

- The role ending in `ingest` writes Sealed Safety Data under `slab/` and `media/`. On the bucket's KMS key it can call `kms:GenerateDataKey` and `kms:Decrypt`.
- The role ending in `read` reads under `slab/`, `media/`, and `slab-manifest/`, and lists those three prefixes. Its only key permission is `kms:Decrypt`.

So the developer draws an inbound arrow to two prefixes for `ingest`, and an outbound arrow from three prefixes for `read`.